Few test files compared with source files points to low test coverage, and Anthropic's claude-code-setup plugin treats it as a reason to suggest a subagent, meaning a specialized Claude instance, that generates tests following the project's conventions. Two other signals lead to the same suggestion: an existing `tests/` or `__tests__/` directory, and jest, pytest or vitest among the dependencies. The subagent runs on sonnet and has the Read, Write, Grep and Glob tools. Its name in the plugin's claude-automation-recommender skill is test-writer.